A courier company's dispatch assistant has a `plan_routes` tool whose solver needs several minutes for a day's deliveries. The developer has been looking for some setting that marks the tool as slow so Claude won't be left idle.

On the Claude Messages API, this is handled by async tools, and the switch is in the tool result. The application answers the call right away with a `tool_result` block whose `status` is `"running"`:

```json
{ "type": "tool_result", "tool_use_id": "toolu_01", "content": "Solver started. Routes are not ready yet.", "status": "running" }
```

That block leaves the call open. Once the solver finishes, the application sends a second `tool_result` with the same `tool_use_id`, carrying the outcome:

```json
{ "type": "tool_result", "tool_use_id": "toolu_01", "content": "14 routes planned for 212 parcels." }
```

The request's `tools` must also declare the wait tool, `{ "type": "wait_20261101", "name": "wait" }`, which Claude calls when it has nothing else to do until a result arrives.